**Explicit cache breakpoints**

Explicit cache breakpoints on the Claude API let you place up to four breakpoints yourself. Each one marks the end of a prefix, meaning a repeating part at the start of the prompt, that prompt caching can store. Using more than one matches the parts of the prompt that change at different rates, so if a later part changes, calls can still read the earlier parts from the cache. In Python, this `cache_control` marker puts a breakpoint on a system prompt held in `prompt`:

```python
system = [{"type": "text", "text": prompt, "cache_control": {"type": "ephemeral"}}]
```